Reviewing a reorganized memory before deciding whether to keep it is possible because the reorganization lands in its own store. The agent's original store is cloned and left unchanged, so an unwanted result can simply be discarded. This is how a dream behaves in Claude Managed Agents: the job, offered in research preview on the Claude API, reads an input memory store plus session transcripts and delivers a separate output memory store.